A site reliability engineer named Tomasz keeps his organization's admin credential in a secrets manager. He plans to reuse it in a new script that reads and edits the rules for admitting outside workloads, and he wonders whether it will work.

If that credential is an Admin API key, it will not. In the Claude API, the federation rule endpoints under `/v1/organizations/federation_rules` (beta) do not accept Admin API keys. Each of them requires an OAuth access token with the `org:admin` scope.

The requirement has no read-only exception. Listing rules, getting one rule and listing a rule's workspaces need the same token as creating, updating, archiving, or adding and removing workspaces. Tomasz can get a suitable token in two ways: from a workload identity federation rule, or from this command:

```
ant auth login --scope org:admin
```